# Maintenance notice template: database restore of our agent server

**To:** teams that use our self-hosted Claude Managed Agents deployment

We are restoring the server's database from a backup. Here is how it affects you.

**If you run workers or applications.** Stop your workers and every application that calls the server before we begin. We will ask for workers again once workspace retention is set to `0`. Applications stay down longer: we first start a session with an agent that isn't paused and confirm that it can run a command.

**If you maintain the deployment.** Automated sync in Argo CD is off, because it can revert our changes and restart what we stopped. Please leave it off until everything is running and its source matches the deployed state.

**If you changed something since the backup.** Tell us about forced stops, revoked keys, sessions that ended and sessions you deleted. An administrator repeats the stops, redoes the other changes, archives the ended sessions and deletes the deleted ones again.

**If you need files from a sandbox.** Sessions that we archive during this work, and sessions created after the backup, lose their `/workspace` files after sandboxes start. We copy those files out first.

**If you wrote data after the backup.** It remains in the database whose name ends in `_upgraded`. We drop that database when nobody needs it, so claim what you want.

**If you use the Files API.** We will run `cma-server files audit` and share the list of files whose contents are gone.

**If you created a scheduled deployment that we paused.** Unpause it yourself when we ask, provided you still want it.